**Avoiding repeat payment for a shared prompt prefix in Claude Code workflows**

Sibling agents in a workflow fan-out can begin with an identical prompt prefix. So that subsequent agents read that prefix from the cache instead of re-paying it, Claude Code 2.1.229 began staggering same-prefix siblings. Anyone who wants the behavior off can assign `0` to the environment variable that controls it, written as `CLAUDE_CODE_WORKFLOW_PREFIX_STAGGER_MS=0`.